In a warehouse inventory service, every call to Claude goes through a home-made wrapper that starts a stopwatch and prints the elapsed time. The developer who maintains it is tired of copying the wrapper into each new module and wants proper traces.

OpenTelemetry SDK tracing on Claude Platform fits this case. It is the form of Claude Platform's OpenTelemetry support that is set up with the SDK, and the other form is API tracing.

Setup has three parts. The developer runs an install command, which is specific to the SDK language in use. Next comes setting up a tracer provider, the OpenTelemetry object that supplies tracers to a program. Finally, SDK options and environment variables configure the tracing. The install commands and settings are listed at `https://platform.claude.com/docs/en/manage-claude/opentelemetry/sdk.md`.